Rafael's logistics agent has a long catalogue of tools and lets Claude look through it for the right one. When a shipment question goes to the wrong tool, he cannot tell what the lookup actually surfaced.

The Claude Messages API records it. Claude's tool search runs as the server tool `tool_search_tool_regex` or `tool_search_tool_bm25`, and the response includes a `tool_search_tool_result` block. The block has a `tool_use_id` and a `content` that is either a `tool_search_tool_search_result` or a `tool_search_tool_result_error`. The search result contains `tool_references`, an array of `tool_reference` blocks, and each one gives a `tool_name`.

Rafael logs those names in Python from the parsed response `message`:

```python
for block in message["content"]:
    if block["type"] == "tool_search_tool_result":
        c = block["content"]
        if c["type"] == "tool_search_tool_search_result":
            print([ref["tool_name"] for ref in c["tool_references"]])
        else:
            print("search failed:", c["error_code"])
```